`allowedProviders` set to `["customEndpoint"]`, together with the gateway's `ANTHROPIC_BASE_URL` in the `env` block, keeps a managed machine's local Claude Code sessions on an LLM gateway. Both belong in the managed settings file (the URL here is a placeholder):

```json
{
  "allowedProviders": ["customEndpoint"],
  "env": {
    "ANTHROPIC_BASE_URL": "https://gateway.example.com"
  }
}
```

Claude Code then sends a local session's model requests to that URL or refuses the session. This requires Claude Code v2.1.285 or later. Some traffic can still go directly to Anthropic, such as cloud sessions, voice dictation audio, version checks, and telemetry.